A `server/discover` request in Model Context Protocol (MCP) specification version 2026-07-28 takes no body parameters other than the standard `_meta` object. In the example below, `_meta` holds the protocol version, the client's name and version under `clientInfo`, and an empty `clientCapabilities` object. Each key carries the `io.modelcontextprotocol/` prefix.

```json
{
  "jsonrpc": "2.0",
  "id": "discover-1",
  "method": "server/discover",
  "params": {
    "_meta": {
      "io.modelcontextprotocol/protocolVersion": "2026-07-28",
      "io.modelcontextprotocol/clientInfo": {
        "name": "ExampleClient",
        "version": "1.0.0"
      },
      "io.modelcontextprotocol/clientCapabilities": {}
    }
  }
}
```